A dedicated Claude account password cannot be created at this time. Claude accounts are instead accessed in one of two ways: "Continue with Google," which uses the person's Google email address and Google password, or "Continue with email," which sends a login link to the person's email address. Those choices appear on claude.ai, the desktop app and the mobile apps.